A cheese importer's developer built a shipment-tracking agent over internal tools and now plans a second private link, assuming that a plain API-driven email drafter cannot share the first one.

The existing link can serve both. It is an MCP tunnel, a research preview on Claude Platform that routes traffic to MCP servers running in a private network. After the tunnel stack is up inside that network, the tunneled servers are usable in two ways.

One is Claude Managed Agents: a tunneled server is added to an agent while creating a session, through the **Create session** dialog box on the Claude Console's Sessions page. The other is the Messages API, which can call the same tunneled servers. The tracking agent takes the first route and the email drafter the second, with both reaching the same shipment tools.